**Q: I'm watching the stream for my Claude Managed Agents multi-agent session and only see sub-agents starting and finishing. How do I see what one of them is doing, or stop it?**

The session-level stream is the primary thread, and it gives a condensed view: the start and end of subagents plus blocking events. Each subagent works in its own session thread, and you can list the threads and then stream one directly:

```
/v1/sessions/:id/threads/:tid/stream
```

To interrupt a specific thread, send a `user.interrupt` event with its `session_thread_id`.